Project-internal material is removed from a team member's `CLAUDE.md` file before that file is shared in the GitHub repository anthropics/claude-code-playground. The scrubbing means that a reader may be looking at a lightly edited version, since some files can differ slightly from their originals. This applies to the collection of real `CLAUDE.md` files kept in `claude-code/claude-md/`.